**Q: Where should the credential live when a chat widget on my website needs answers from Claude? I'd love to skip running a server.**

Keep it on a back end that you run. Anyone who uses a webpage can read a credential in that page's code, so a key shipped with the widget is visible to every visitor. For that reason, a web app should call the Claude API from its own back end rather than from code running in users' browsers.

The typical arrangement has two hops. The widget calls your back end, and the back end, which holds the credential, calls the Claude API. Have the back end create a new request rather than forwarding the browser's request unchanged.